**How the Microsoft 365 connector for Claude authenticates work or school accounts**

The Microsoft 365 connector is an Anthropic-hosted integration, available on all Claude plans, that lets Claude reach Outlook, SharePoint, OneDrive, and Teams. For work or school accounts it uses OAuth 2.0 On-Behalf-Of (OBO), an industry-standard form of delegated authentication.

Tokens are exchanged in two stages. The user first authenticates and obtains an access token for the connector's MCP server. The public client protects this step with Proof Key for Code Exchange (PKCE), which prevents interception of the authorization code. The MCP server then trades that token for Microsoft Graph API access through the OBO flow, using confidential client credentials. Neither the user nor their Claude client can access the resulting OBO tokens; the MCP server alone can use them. While the Claude backend caches access and refresh tokens, it keeps them encrypted.

The two kinds of token have different lifetimes. An access token typically lasts 60-90 minutes under Microsoft Entra ID defaults and is refreshed automatically. A refresh token expires by default after 90 days of inactivity, and the user must then authenticate again. A token lifetime policy in Microsoft Entra ID can customize that period. An admin or the user can revoke access at any time through Microsoft Entra ID. The connector doesn't see or store passwords.

Tokens also keep organizations apart. The connector runs in a common-scoped multi-tenant configuration, where a tenant is an organization's directory in Microsoft Entra. Each access token is digitally signed and binds the user to their organization's tenant, which enforces the isolation between tenants cryptographically.